Taking one workspace off the list kept by an `include` or `exclude` telemetry destination in the Claude API calls for a DELETE request aimed at that workspace. It differs from `DELETE /v1/organizations/telemetry_destinations/{destination_id}`, which deletes the OpenTelemetry destination together with its workspace list. The single-workspace request is the beta endpoint `DELETE /v1/organizations/telemetry_destinations/{destination_id}/workspaces/{workspace_id}`, known as Remove a Telemetry Destination Workspace.